Reactivating a Claude Developer API key that has passed its end date isn't possible. You can delete it, and restoring access means creating a fresh key. Until a workload switches to the replacement, each Claude API request it sends with the old key fails. The status code on those failures is 401, and the error is `authentication_error`.